Out of habit, the author of a math-club code reviewer generates a fresh random identifier for everything the server sends, including its answers to Claude's file requests.

That identifier isn't the server's to invent. When Claude's text editor tool (`str_replace_based_edit_tool` on the Messages API) issues a `view` call, the application answers with a `tool_result` block inside a new `user` message. The block has three fields: `type` set to `tool_result`, `tool_use_id` copied from the `id` of Claude's `tool_use` block, and `content`, a string with the file's text. As a Python dictionary, answering a call whose `id` was `toolu_01AbCdEfGhIjKlMnOpQrStU`:

```python
{
    "type": "tool_result",
    "tool_use_id": "toolu_01AbCdEfGhIjKlMnOpQrStU",
    "content": '1: def is_prime(n):\n2:     """Check if a number is prime."""\n3:     if n <= 1:',
}
```

The prepended line numbers are optional, though essential for using `view_range` and `insert_line` successfully.